About thirty miniprotein binder designs make up the final panel, chosen from survivors grouped by backbone shape so that the selection spans as many groups as the scores permit. Each sequence is also checked for close copying of the target, the provided structures or the controls. Earlier, inexpensive checks are meant to steer every selection round by deciding which candidates stay, go or get redesigned, and the reasons for setting candidates aside are logged throughout. These are requests made to Claude in the design brief for Anthropic's Binder Gauntlet skill.